A new member added to a Workspace through the Claude API can start as an admin, a developer, a restricted developer or a user, but not in the billing role. In the request to the beta Create Workspace Member endpoint, those choices are written `"workspace_admin"`, `"workspace_developer"`, `"workspace_restricted_developer"` and `"workspace_user"`, while `workspace_billing` is not allowed. The body parameter carrying this choice is `workspace_role`, whose type is named `BetaNoBillingWorkspaceRole`.